**Asking a smart report how people feel about a named colleague**

A custom question on how the team feels about a particular named manager isn't allowed in a Claude smart report, and neither is one about that manager's morale. Both fall under sentiment about people, a restricted topic protected by guardrails that can't be turned off. The same guardrails withhold summaries of sessions where Claude identifies the topic. Smart reports, a Claude Enterprise feature, help with understanding adoption and planning investment in Claude, and they should not be used to evaluate individual performance or make employment decisions.